The background loop in a grant-writing assistant sends a small call to Claude Fable 5.1, ignores the response, and sleeps until the next round. Its author assumed a call that asks for no text could never be turned away.

It can. The call is a prompt cache keep-alive, a `max_tokens: 0` request on the unchanged prefix (the cached opening of the prompt) every 4 minutes, and rate limits can refuse it. In Anthropic's August 26, 2026 test on Claude Fable 5.1 with 45-minute pauses, three sessions sent each keep-alive once and lost requests to rate-limit refusals. They were left out of the mean.

The reported $0.71 USD per 5-issue session came from six other sessions that sent any refused keep-alive again within two seconds. The loop should check each response and resend a refusal just as promptly. Even with resends, the 1-hour cache cost less at those pauses, $0.59 USD.